**Q: The sample contraception language in the clinical-trial-protocol skill's NIH/FDA template covers men as well as women, correct?**

Correct. The example inclusion criteria in the NIH/FDA protocol template bundled with the clinical-trial-protocol skill (Anthropic's anthropics/healthcare repository) have one item for each. For females of reproductive potential, the example requires highly effective contraception for at least 1 month prior to screening, plus agreement to use such a method during study participation and for an additional `<specify duration>` weeks after `<study intervention>` administration ends. The angle brackets mark placeholders the author fills in. For males of reproductive potential, it requires condoms or other methods to ensure effective contraception with a partner. Both items are example text, meant to be customized as needed.